The maintainer of a board-game rules wiki has a GitHub Actions workflow that asks Claude to summarize edits, and she needs the job to prove which repository it runs in before her script starts. With Workload Identity Federation (WIF), that proof is GitHub's OIDC identity token, which is exchanged for a short-lived Anthropic access token. GitHub issues it only to jobs that request it, so the workflow grants this permission:

```yaml
permissions:
  id-token: write
  contents: read
```

A step placed before the script then fetches the token and writes it to the file that the `ANTHROPIC_IDENTITY_TOKEN_FILE` environment variable names:

```yaml
- name: Fetch GitHub OIDC token
  run: |
    curl -sS -H "Authorization: Bearer $ACTIONS_ID_TOKEN_REQUEST_TOKEN" \
      "$ACTIONS_ID_TOKEN_REQUEST_URL&audience=https://api.anthropic.com" \
      | jq -r .value > "$ANTHROPIC_IDENTITY_TOKEN_FILE"
```

The runner exposes both `ACTIONS_ID_TOKEN_REQUEST_URL` and `ACTIONS_ID_TOKEN_REQUEST_TOKEN` inside the job. The audience is `https://api.anthropic.com`.